A merchant-support agent, Leila, gets a request about refunds that really belongs to the payments engineers. Usually she copies the text into their channel, and the engineers go back to the reporter with questions already answered.

Claude Tag's `!fork` command hands a Slack thread to another team's channel. Leila sends it from inside the request's thread:

```text
@Claude !fork #payments-eng take this request: the reporter needs refunds on partial orders, and their screenshots and the duplicate check are in the linked thread.
```

Claude starts a new thread in #payments-eng with the request as background, and it leaves a link in the original thread. The requester can follow the work through that link without being asked for the details again.

The channel Leila names must be public, and both she and Claude must be in it.